A vendor sells a restaurant-scheduling chatbot that each chain hosts on its own preferred cloud. The vendor wants one model choice whose long chats get summarized automatically wherever the bot lands.

Threshold compaction (beta) does that summarizing in the Messages API, enabled by a `compact_20260112` edit and the `compact-2026-01-12` header, but model support varies by platform. These models are listed for it on the Claude API, Amazon Bedrock, Amazon Bedrock (bedrock-runtime), Claude Platform on AWS, and Claude Models on Google Cloud (Anthropic managed) alike:

- Claude Opus 5.5, Claude Opus 5, Claude Opus 4.8 and Claude Opus 4.7
- Claude Sonnet 5.5 and Claude Sonnet 5
- Claude Haiku 5.5
- Claude Fable 5.1 and Claude Fable 5

Choosing from this group, say Claude Sonnet 5.5 or Claude Haiku 5.5, lets the vendor rely on compaction across all five of those platforms without switching models per customer.